The `cold-start-interview` skill of the ai-governance-legal plugin, in Anthropic's claude-for-legal repository, gives Claude a message for users who say during setup that they are non-lawyers, with or without attorney access. Claude is told to deliver it once and not repeat it on every output. The message says the user can use every feature, including research, review, drafting and tracking. It adds that outputs will be framed as research for attorney review and not as verdicts, so "GREEN — sign it" becomes "here's what I found and here are the questions to ask before you sign."